The `modernize-transform` command of Anthropic's Code Modernization plugin contains a human gate at the end of Step 0. Claude presents a plan and then stops, under the instruction to "write no code until the user explicitly approves", using plan mode if it is available. The plan covers five things: which source files are in scope, the target structure, which rules and behaviors the new code implements, how equivalence will be proved, and anything ambiguous that needs a human decision now.